**Published or offered in chat: two header wordings**

Whether a dashboard page was actually published during a run decides how its header is worded in the Claude for Manufacturing plugin. A page handed over in the conversation says *Generated [timestamp] · data as of [timestamp]*. Only a page that the run published may use the other label, as in "Updated Sep 1, 2026 04:12 · data as of Sep 1, 2026 03:52". The plugin's artifact style guide reserves the word "Updated" for that case, following `live-dashboard.md`.